**When to retry in a few minutes, and when to escalate**

Retrying after a few minutes is the right response when Anthropic couldn't perform its check on a customer-owned bucket for Enterprise Frontier Safeguards (beta), and a problem that keeps returning goes to your Anthropic account team. This can happen while you activate the External Storage, which is Anthropic's record of the bucket, or while you attach the bucket to a workspace. The Claude Admin API signals it with a 503 error in which `error.details.error_code` is absent.